A team running Claude Mythos 5.2 or Mythos 5.1 on Claude Platform on AWS cannot adjust effort through a system message's `output_config`; no Mythos model has that option there. Microsoft Foundry does allow it for Mythos, provided the deployment is Hosted on Anthropic, and the same requirement holds for the Fable models and Claude Opus 5.6. Foundry covers all models that support the capability. It is the per-message `effort` beta, requested with `mid-conversation-output-config-2026-07-01`.